**Q: The old beta MCP tunnel is archived and the new one works. Anything left to clean up on our side?**

The old credentials are the last step when you replace a Claude Enterprise tunnel marked "This is a beta tunnel." Delete them for each install of the old tunnel:

- **Helm:** Delete the old install's Secret, which by default is `mcp-tunnel` in the `mcp-tunnel` namespace.
- **Docker Compose:** Delete the old install's `data/` directory, referring to it by its full path.

Use commands that don't name `mcp-tunnel-3`. That name belongs to the replacement install, and a removal command that names it or runs in its directory acts on the new install.